Any new deployment will see a GitHub Actions workflow break if a hardcoded value tagged "[must fix]" is left in place. The tag comes from an audit that covers all five workflow files of Anthropic's riv2025-long-horizon-coding-agent-demo, an archived repository built for the AWS re:Invent 2025 demo. That audit, titled "Hardcoded values in GitHub Actions workflow files", is item B among the required changes for forks in LEARNINGS.md.